Three people are building a recipe-scaling app on their laptops. Each has pasted a personal Claude API key into the same Python file, and every merge overwrites someone else's line.

The Anthropic Python SDK removes the need for that line. When the client is constructed with no arguments, it resolves credentials from the environment:

```python
import anthropic

client = anthropic.Anthropic()
```

It can find them in the `ANTHROPIC_API_KEY` environment variable, in the `ANTHROPIC_AUTH_TOKEN` environment variable, or in a profile created by `ant auth login`. Each teammate sets up one of these on their own machine, and the shared file stays identical for all three. For local development with the Claude API in Python, this no-argument form is the preferred one, and a key should not be hardcoded.